To be asked personally before Claude edits a file or runs most shell commands in the Claude Code extension for VS Code, choose the **Manual** permission mode. To hand that checking to a second model, which then reviews most of Claude's actions in place of prompting you, choose **Auto**. The review in **Auto** covers most actions, not every one, and the prompts in **Manual** cover most shell commands, not all of them.